**Reviewer's guide: what to ask about a Claude app eval score before relying on it**

A colleague reports that a rewritten prompt raised the eval score of a Claude-powered app and proposes to ship it. The score comes from a runner, a program that loads the inputs, runs the app against each, grades every output, writes per-case results to disk and prints a summary line. Four questions show how much weight the number can bear.

*Does the summary line include a confidence interval?* It should appear beside the headline score. The interval is what lets a reader distinguish a real signal from noise.

*Were any passes earned on a second try?* By default, scoring is strict per attempt: a case that failed and then passed only when re-run is a fail. If the team deliberately chose another rule, find out what it is. Under either rule, the cost figure includes every attempt, failed ones too.

*Can the data show how many attempts ran and how many were scored?* A trustworthy runner saves the retry count along with each attempt, so the gap between those two numbers is readable in the results instead of being discoverable only from the bill.

*Does each case's evidence come from a single call?* Open a few cases in the results directory, which for a new eval defaults to `.claude/hillclimb/<flow>/baseline/`, with `v1/`, `v2/` and further siblings added by later hillclimb runs. A team's own layout is acceptable as well. In either arrangement, each case should hold the full transcript, `usage`, cost and grade, and all four should belong to the same model call.